**A trace destination in the Claude Console**

Adding a destination in the Claude Console causes Claude Platform activity to arrive in an observability tool. After one is added, every agent turn, model call, and tool use reaches that tool as a standard OpenTelemetry trace. The traces carry latency, tokens, and IDs. Anthropic described this setup on October 14, 2026, when OpenTelemetry traces on the Claude Platform were released in public beta.